**Q: What exactly is Enterprise Frontier Safeguards? Our security lead mentioned it and I've never heard of it.**

Enterprise Frontier Safeguards (EFS), currently in beta, is Zero Data Retention (ZDR) for eligible organizations that use Claude's most capable models. Under EFS, Anthropic doesn't keep your prompts and responses. Data known as Sealed Safety Data is instead written to storage that your organization owns.

EFS has two parts. The first is that customer-owned storage. The second is review of Safety Cases, which is done by people at your own organization. Both are included in EFS, so plan for the storage and for the reviewers.